**Bringing Claude Code's Default model option under the model allowlist**

An organization that limits model selection in Claude Code with the `availableModels` allowlist may want that list to govern the Default model option too. The managed setting that extends the allowlist this way is `enforceAvailableModels`, set to `true`. Claude Enterprise provides a native admin UI for managed settings, while Claude Console (API) has none, so Console teams push settings to developer machines through MDM (mobile device management) or configuration management tools.

```json
{ "enforceAvailableModels": true }
```